**Auto-fix is on, main moved ahead, and now my PR has a merge conflict. Why hasn't Claude Code done anything?**

Claude was never notified. Auto-fix responds to GitHub events for the pull request, such as new review comments and CI check failures. GitHub doesn't emit a webhook when the base branch advances and creates a merge conflict, so auto-fix can't react to conflicts on its own, and waiting for it won't help. To resolve the conflict, open the Claude Code session that is watching the PR and ask Claude to rebase.